Shadow mode carries no promise that every upload gets through. In Inference hooks for Claude Enterprise, it is the state where an organization's AI security server returns verdicts on live traffic and its denials block nothing. When **Check files**, the switch for the beta file checks, is also on, a few files are refused anyway. One example is an upload that arrives when Anthropic can't read the organization's settings.